Yusuf saw a colleague use Claude to compare payroll vendors and assumed that the method was meant for HR purchases. He owns a furniture workshop and faces two unrelated choices: three insurance quotes and several contractor bids for a new loading dock. The same workflow covers both. Claude reads unstructured documents, extracts what matters for a decision, and creates structured comparisons, so any set of competing proposals qualifies, including software vendors, insurance quotes and contractor bids. For each decision, Yusuf uploads the documents with the (+) button in the chat or drags them into the conversation, tells Claude what matters to him, and asks for a side-by-side comparison spreadsheet with hidden fees and concerning terms flagged.